**`/v1/organizations/telemetry_destinations/{destination_id}/workspaces`**

This path, part of the Claude API's beta Organization endpoints, exposes the workspace list of a telemetry destination, which is an OpenTelemetry destination registered for the organization. A `GET` on it returns the workspaces on that list, newest entry first. Appending a `{workspace_id}` addresses a single entry: `POST` adds that one workspace to the list and `DELETE` removes it.

```
GET    /v1/organizations/telemetry_destinations/{destination_id}/workspaces
POST   /v1/organizations/telemetry_destinations/{destination_id}/workspaces/{workspace_id}
DELETE /v1/organizations/telemetry_destinations/{destination_id}/workspaces/{workspace_id}
```